**I've used Copilot and Cursor autocomplete for years. Claude Code is more of the same, right? What would I even try it on?**

It isn't autocomplete. Copilot or Cursor autocomplete suggests the next few lines as you type. Claude Code is an agent that takes a whole task, such as "fix the failing tests", and then reads files, runs commands and makes multi-file edits until the job is done. You hand it a problem to work on, not a sentence to finish.

For a first try, pick a bug that is tedious but not hard, the kind you've been putting off. A flaky test is a good candidate:

```
the test in [file] is flaky, figure out why
```

Skip the long explanation of how the code works and let Claude Code read it directly.